A contractor has inherited a Windows desktop video app and wants to know whether moving the interface from the older forms-style windows to a XAML-based one means writing a second bridge to Zoom's native library. She opens the quickstart folder and is unsure which pieces she can keep.

The UI Integration Guide for Zoom Video SDK Windows, part of the Zoom plugin in Anthropic's knowledge-work-plugins repository, shows that one bridge serves both. The WPF sample in the `videosdk-windows-dotnet-desktop-framework-quickstart` folder has two projects. `ZoomVideoSDK.Wrapper` is the C++/CLI bridge, the layer between C# code and the native C++ SDK. It holds `ZoomSDKManager.h` and `ZoomSDKManager.cpp` and is shared with the WinForms sample. `ZoomVideoSDK.WPF` is the C# WPF app. She keeps `ZoomVideoSDK.Wrapper` and looks to `ZoomVideoSDK.WPF` for the WPF-specific handling.